Gareth operates Claude Code's self-hosted runner for an engineering department, and his sessions run under server-managed settings. He passes a flag meant to give nested access to the model. After an upgrade that access is missing, and he checks the release notes for the reason.

Claude Code 2.1.348 lists a breaking change to the self-hosted runner's `--nested-model-access`. The flag was changed to work as it did in 2.1.346. That means there is no nested model access under server-managed settings, and none under Anthropic-managed git.

Either condition is enough to rule it out. Gareth's setup uses server-managed settings, so on 2.1.348 he gets no nested model access, matching the behavior of version 2.1.346. A colleague whose sessions use Anthropic-managed git is in the same position.